# Credentials for a Zoom Video SDK app on iOS

The Zoom plugin is a partner-built Claude plugin in Anthropic's `knowledge-work-plugins` repository on GitHub, made for planning, building and debugging Zoom integrations. Its `video-sdk` skill includes a reference page, "iOS Environment Variables", at `partner-built/zoom-plugin/skills/video-sdk/ios/references/environment-variables.md`. An environment variable is a named configuration value that a program reads from its surroundings.

The table on that page has five entries. Three are marked required for a Zoom Video SDK iOS integration: `ZOOM_VIDEO_SDK_KEY`, `ZOOM_VIDEO_SDK_SECRET` and `VIDEO_SDK_TOKEN_ENDPOINT`. The other two, `VIDEO_SDK_SESSION_NAME` and `VIDEO_SDK_USER_NAME`, are marked "Runtime".

Two of the three required variables are credentials issued for the Video SDK app. The reference describes the purpose of `ZOOM_VIDEO_SDK_KEY` as "Video SDK app credential pair" and marks it simply "Yes" under Required. A developer looks it up in Zoom Marketplace -> Video SDK app -> App Credentials, and `ZOOM_VIDEO_SDK_SECRET` is found at that same location.

Although the key and the secret share an origin, their requirements differ. The secret carries a condition: the reference marks it "Yes (server only)". Its stated use is "JWT signing for Video SDK token", where JWT stands for JSON Web Token, a signed token format. The secret is therefore a server setting that signs the Video SDK token, and the reference does not list it as something the iOS app needs. Of the three required variables, it is the only one with a server-only qualifier.